**Q: I'm new to Zoom development and want meetings inside my Linux app with my own interface. Should I just build the custom UI right away?**

Hold off on the custom UI. The Zoom plugin for Claude, in Anthropic's knowledge-work-plugins repository, includes a Meeting SDK Linux preflight runbook whose advice is to choose the default/full UI first and move to custom UI after joining and starting meetings is stable. Its very first check is the integration surface: confirm that you are on a Meeting SDK embed path for Linux, not using only a REST `join_url`. If your app runs on a wrapper platform, meaning Web, React Native or Electron, the runbook notes that extra runtime and bridge checks are required.